# A planning conversation before leaving Claude Opus 5.5

**Developer:** Our Python service is moving to Claude Fable 5.2. Isn't it just this?

```python
model = "claude-opus-5-5"  # Before
model = "claude-fable-5-2"  # After
```

**Platform lead:** That is the ID change, and much carries over. The two share Messages API and tool use patterns, both always think adaptively, and both reject forced tool choice with a 400. What's left depends on how an organization is set up and where it sends requests.

**Developer:** Starting with what?

**Platform lead:** Retention. Claude Fable 5.2 requires 30 days of it. An organization or workspace on legacy zero data retention, Legacy ZDR, can't use the model without Anthropic's express authorization. It has to enable 30-day retention for a workspace or contact its account team first. Skip that and every Claude API request gets a 400 `invalid_request_error`.

**Developer:** Anything similar?

**Platform lead:** Customer-managed encryption keys, CMEK. In such an organization structured outputs work on Claude Opus 5.5 and not on Claude Fable 5.2. Migrated requests lose `strict: true` and `output_config.format`, and the application validates the output itself.

**Developer:** We also send `speed: "fast"` for fast mode.

**Platform lead:** Keep it for Messages API requests on the Claude API and on Claude Models on Google Cloud, Anthropic managed or Google managed; Google Cloud prices the Google managed option. Microsoft Foundry deployments hosted on Anthropic work differently: omit `speed` and call a `claude-fable-5-2-fast` deployment. Delete the setting in Claude Managed Agents, and wherever fast mode isn't listed for the model you're moving to.